**Questions and answers: getting content out of and into pages with browser use**

These answers cover the browser use tool, which a Claude Messages API request declares as `browser_toolset_20260801`. Every call runs in the application's own browser, handled by application code called the executor.

*Is JavaScript needed to extract an article's text?*

No. `get_page_text` is available by default and returns what the page visibly shows as plain text, favoring the main article content. It fits articles, documentation and similarly text-heavy pages. The optional `tab_id` selects a tab other than the active one.

*What does `javascript_exec` return?*

It runs the string in `text` as JavaScript within the page's context and reports the value of the final expression as text. For this input, the result is `3`:

```json
{ "text": "const n = 1; n + 2" }
```

*Why is `javascript_exec` absent from the members Claude is offered?*

It is disabled by default. Setting `"javascript_exec": { "enabled": true }` inside the toolset entry's `configs` object turns it on. Leave it off unless the task needs it.

*How does a file get attached to an upload field?*

Through `file_upload`, which is also disabled by default. Its `target` is a `RefTarget`, a reference to the file-input element, so a coordinate does not serve here.

*Where do the uploaded files come from?*

Two parameters name them. `paths` refers to the executor's filesystem, and `document_ids` refers to documents that the application has staged. A call may use either or both, and at least one is required.

*Can page text be trusted once it is extracted?*

No. Everything a page supplies is untrusted input, and page reads should be built from what the page renders rather than from raw DOM source.